**`read_only`: two situations that call for it**

`read_only` is an access setting used when attaching a memory store (beta) to a Claude Managed Agents session. The first case for it is a session that merely consults shared reference material and has no need for `read_write`. The second is a store that has grown past its useful scope. That store is attached as `read_only` next to a fresh one, which lets the agent read from both while its writes land only in the new store.